**Q: I typed the code on Microsoft's page, Claude Code showed `Continue as` with my account, I hit Enter, and I'm still not signed in. What did I do wrong?**

Enter alone cancelled the sign-in. In the confirmation for an in-app Entra ID device-code sign-in, **No, cancel** is preselected, and Claude Code saves nothing before you confirm. Sign in again and select **Yes, continue**.

Choose **Yes, continue** only if the account shown is your own. Where Claude Code shows no account, choose it only if you entered the code yourself. Otherwise, select **No, cancel**.

If you sign in from a terminal with `claude auth login --organization-gateway`, as VS Code users do, type `y` and press Enter to continue. Pressing Enter alone cancels there too.